# Retrospective: extending a Claude Opus 5.6 service to cloud platforms

**Background.** The service began on the Claude API with Claude Opus 5.6, the latest Opus model (status Active), which Anthropic released on December 21, 2026 for long-running agentic coding and knowledge work. It is the suggested first choice for most workloads and will not be retired before December 21, 2027. We then added Amazon Bedrock and Microsoft Foundry.

**Finding 1: one constant was not enough.** Our Python config held a single model ID. Bedrock (bedrock-runtime) is the exception among the platforms and needs a prefixed form. We replaced the constant with a lookup:

```python
def opus_id(platform):
    if platform == "bedrock-runtime":
        return "global.anthropic.claude-opus-5-6"
    return "claude-opus-5-6"
```

The plain ID is correct on the five other platforms that carry the model: the Claude API, Microsoft Foundry, Claude Platform on AWS, Claude Models on Google Cloud (Google managed) and Claude Models on Google Cloud (Anthropic managed). Note that the two AWS offerings differ from each other.

**Finding 2: Foundry has a hosting condition.** Claude Opus 5.6 on Microsoft Foundry requires the **Hosted on Anthropic** hosting option. Our plan had not specified one.

**Finding 3: retention belongs at the start of the plan.** The model calls for 30-day data retention, with an exception for organizations eligible to use it with zero data retention. On the Claude API, a request that falls short returns a 400 error. Teams on a cloud platform, and teams using zero data retention, are meant to check the model-specific data retention requirements first. We read them late, and that step now opens our platform plan.